**Got a 400 removing a user from an RBAC group. Which error codes does that endpoint have for 400?**

Two codes of the Claude API's beta Remove RBAC Group Member endpoint come with HTTP status 400: `rbac_group_grants_owner_access` and `rbac_group_owner_access_unconfirmed`. Because they share a status, the 400 alone won't tell you which one you hit. Check the value of `error.details.error_code` in the response body to tell them apart. The call, `DELETE /v1/organizations/rbac_groups/{rbac_group_id}/members/{user_id}`, can also return the API's general HTTP errors. It removes a User from a role-based access control group and is available to Claude Enterprise organizations only.